Real spend, clicks and conversions from a user's own ad accounts, along with keyword-level diagnostics on Google Search, are what one Claude marketplace plugin says it brings into chat. It links six platforms: LinkedIn, ChatGPT Ads, X, TikTok, Google and Meta, where Meta covers both Facebook and Instagram. The plugin making this claim in its listing is AdWhispr Ads & Marketing Agent.